**Q: I picked Cross Account Access for Zoom BYOS. What goes in the ARN field, and where do I find my Zoom Account ID?**

Cross Account Access is the IAM-role authentication method of Zoom Video SDK BYOS (Bring Your Own Storage), the feature that writes cloud recordings to your Amazon S3 bucket. In the ARN field, enter your role's ARN in this format, substituting your own AWS account ID:

```
arn:aws:iam::YOUR_AWS_ACCOUNT_ID:role/ZoomArchivingRole
```

Your Zoom Account ID is available in two places. It appears in the help text below the ARN field, and you can also retrieve it through Zoom's Get Account Settings API. You will use that ID in the role's trust relationship.